A prototype built by a single business team helps only that team until someone hardens it into an application the whole company can use. At World Wide Technology, that step falls to the engineers who switched to agentic coding with Claude in February 2026. Business teams prototype the tools they need in Claude, and these engineers take the proven ones company-wide. According to Anthropic's case study of WWT, this engineering work is what allows the company's use of Claude to scale.